# Everyday questions about Claude Code sessions

**I know the pull request number but not which session handled it. How do I find it?**
Pass the number to the `--from-pr` flag:

```bash
claude --from-pr 1234
```

Substitute your own number for `1234`. The session picker opens showing only sessions linked to that pull request (PR).

**All I have is the PR's URL. Does that help?**
Yes. Paste it into the search of the `/resume` picker.

**What creates the link between a session and a PR?**
Claude Code records it in two situations. One is Claude creating the PR by running `gh pr create` or `glab mr create`. The other is Claude working on an existing PR.

**Claude's reply mentions `[Image #1]`. Can I view that image?**
The reference is a link. Use `Cmd+Click` on a Mac, or `Ctrl+Click` on Windows or Linux, and the image opens in your default viewer.

**Does a session have to run in a code repository?**
No, any directory will do. You can launch Claude Code in a notes vault, a documentation folder or a set of markdown files, then search, edit and reorganize the content as you would code.

**I changed a file in another app during a session. Will Claude notice?**
It sees the edit the next time it reads that file, because files are read fresh on every tool call.